**Q: My cost forecast has Claude Sonnet 5 going up to $3 / $15 per million tokens on September 1, 2026. Is that still right?**

That forecast is out of date, because the increase was cancelled. On August 10, 2026, Anthropic made the introductory pricing for Claude Sonnet 5 its standard price: $2 / $10 USD per MTok (million tokens). The move to $3 / $15 USD per MTok had been scheduled for September 1, 2026, and the August 10 announcement called it off. In your forecast, remove the September step and treat $2 / $10 as the regular Claude Sonnet 5 rate, no longer a temporary one.